**If the API shrinks my context for me, Claude reads something different than before. Why wouldn't that count as changing history?**

Because the prefix check, run on thinking blocks by models with preserved thinking such as Claude Sonnet 5.6, compares what you sent and not what Claude read. Context editing and compaction at a token threshold alter only what Claude reads, so they never count as changes. Trimming or summarizing older turns in your own code is different, since that changes earlier messages you send. Don't extend the rule to on-demand compaction: it isn't covered, and it has its own conditions that must hold for kept thinking to stay valid.